A new prompt for a fitness-coaching app scores slightly above the original, yet its cell in the eval report has no colour. The product manager asks whether the gain is real and where to check.

Claude's hillclimb eval report leaves differences within noise neutral. In the hillclimb/v2 `state.json`, a `Variant` (one tested version) has an optional `paired` field holding the paired per-case delta against the baseline, by split and by criterion:

```ts
paired?: { [split]: { [metric_id]: PairedDelta } }
// PairedDelta
{ mean: number, ci_lo: number, ci_hi: number, n: number, significant: boolean }
```

A `PairedDelta` compares the two variants on the cases present in both, and `significant` is true when the confidence interval excludes zero. The renderer uses that flag to decide whether a cell is heat-tinted. The numbers remain in `paired` for audit, so the developer can show the manager the mean and interval.